**Where does Claude Code keep custom themes on disk, and what's this `custom:` value in my theme preference?**

Every custom Claude Code theme is a JSON file in the `~/.claude/themes/` directory. The filename with `.json` removed is the theme's slug. When you select the theme, Claude Code stores `custom:<slug>` as your theme preference.

Take a file saved as `~/.claude/themes/dracula.json`. Its slug is `dracula`, and selecting it records `custom:dracula`. The slug comes from the filename and not from the optional `name` field inside the file. That field sets the label shown in `/theme`, so a file containing `"name": "Dracula"` appears as Dracula in the list while the stored preference uses the slug.